To tell whether a permission request in the Python Agent SDK came from a subagent or from the main agent, a `can_use_tool` callback checks one context value: a subagent's call carries that subagent's ID, while a main agent call carries `None`. The field is `agent_id`. To know exactly which tool call the prompt concerns, the callback reads `tool_use_id`, which is never missing by the time it reaches `can_use_tool`. Both live on `ToolPermissionContext`.

```python
async def can_use_tool(tool_name, input_data, context):
    origin = context.agent_id or "main agent"
    print(origin, context.tool_use_id, tool_name)
    return PermissionResultAllow()
```